**Q: What's the `tenant` claim for if `iss` already tells me the customer in a Claude Managed Agents grant?**

It's an extra check worth considering. For a workload authorization grant (beta, available by request), the required issuer check is that `iss` exactly matches a customer issuer you stored, meaning the Anthropic URL that identifies the organization running the agents. Claude Managed Agents uses a unique issuer URL for each customer. Some other issuers, however, serve many customers and tell them apart by `tenant`, so consider also requiring `tenant` to match the customer.

In a Managed Agents grant, `tenant` is the ID at the end of `iss`:

```json
{
  "iss": "https://identity.anthropic.com/issuers/iss_abcdefghijklmnopqrstuv",
  "tenant": "iss_abcdefghijklmnopqrstuv"
}
```